Some Model Context Protocol (MCP) servers need their OAuth redirect URI registered ahead of time, in the form `http://localhost:PORT/callback`. Claude Code's default is to choose a random available port for the callback, so a registered URI such as `http://localhost:8080/callback` calls for a fixed port. For HTTP and SSE servers, you pin the port when adding the server with `claude mcp add`, using the `--callback-port` flag:

```bash
claude mcp add --transport http --callback-port 8080 my-server https://mcp.example.com/mcp
```